**Is every exception from the Anthropic TypeScript SDK a network or server problem?**

*Our error dashboard has two buckets, "couldn't connect" and "API returned an error". I figure that covers it.*

Two errors fit neither bucket. `APIUserAbortError` comes from your own code: you aborted a request through an `AbortSignal` passed in the `signal` request option, or you called `abort()` on a stream from `client.messages.stream()`. `AnthropicError` means that the SDK itself failed, for example by refusing a long non-streaming request.

They behave differently under a type check. A test for `Anthropic.APIError` matches `APIUserAbortError`, so deliberate cancellations get counted with real API failures unless you separate them first. The same test misses a plain `AnthropicError`, which is the parent class of `APIError` and needs its own branch.